**The oversized-image 400, word for word**

The oversized-image rejection is a 400 `invalid_request_error` from the Claude Messages API. It occurs when an image block with `"transformations": {"oversized_image": "error"}` would have to be resized. For an embedded 1920×1080 image sent to a standard-tier Claude model, the message is:

```text
messages.0.content.0: image dimensions 1920x1080 exceed the maximum image size of a model named on this request and would be downsized to 1456x819; scale the image to at most 1456x819 or set the image's oversized_image setting to "downsize"
```

An image of that size is within the limits of the high-resolution tier.